Planning to swap the machine account behind a car-dealership listing writer, the lead engineer asks what will keep charging dealers during the switch and what will go quiet.

The dealers pay through Linked billing, a beta Claude API feature that bills their own Claude organizations, and the machine account is the app's operator service account. Shortly after a different operator is selected, two kinds of request stop billing customers: those made with a customer access token the back end already holds, and those made as the earlier service account.

Requests made as the new operator service account can still bill linked dealers. There is one exception. If the team turned off operator-only authentication, only customers' own access tokens can bill, so the new account's credential doesn't fill the gap. Each dealer whose tokens the back end uses has to link again.